# Troubleshooting: plugins vanished for members of a Claude organization

These symptoms in a Claude Team or Enterprise organization point to the switch for plugins and skills, under **Policy** in **Organization settings**, which applies to every member.

**"Skills must be enabled in order to use plugins." appears in claude.ai.** Members see a notice like this on **Customize > Plugins**, or on **Plugins** if the sidebar shows that instead, when the switch is off. In that state they can't add or use plugins in claude.ai, and the organization's own skills are off too.

**A required plugin's hooks aren't running.** Setting a plugin's availability to **Required** doesn't exempt it. When the switch stops a plugin from loading, that plugin's hooks stop along with it.

**The Claude Science desktop app is missing organization content.** While plugins and skills are off, the app stops receiving the organization's plugins and the skills from claude.ai.

**Plugins are back, but a member's edits are gone.** Turning the switch off may lead Claude Desktop to remove the synced plugins and skills it had saved on members' computers, including any changes members made to them. Plugins the organization installs by default or requires can be removed, and so can plugins members installed or uploaded to their own accounts. Re-enabling downloads the plugins and skills again without those changes.

**The goal was only to keep synced plugins out of Claude Code.** The Policy switch is broader than that goal needs. An Owner can turn it back on, and the narrower control is `syncClaudeAiPlugins`, set to `false` in Claude Code managed settings. That setting stops the sync into the Claude Code command line and Claude Desktop's **Code** tab, while claude.ai and Cowork keep their plugins.